**I've been reading through the Docker self-hosted sandbox demo in claude-quickstarts and got curious. What is Claude actually told about the place it's running in, and about whether files stick around?**

The system prompt of the "Self-hosted sandbox demo" agent is two sentences, written below the frontmatter of `agents/sandbox-demo.md`:

```text
You are a demo assistant running in a self-hosted sandbox: a fresh Docker
container per session with bash, ripgrep, git, curl, and jq. Your working
tree is /workspace and it persists across the messages of one session.
```

Claude is given its role, a demo assistant, and its surroundings: a new Docker container for each session, equipped with bash, ripgrep, git, curl and jq. On files, the prompt names `/workspace` as the working tree and states that it persists from message to message within a single session.